# Worked example: finding the minimum Ruby SDK version for a tool-using app

A team is building a Ruby application on anthropic-sdk-ruby and has five requirements. The minimum version is the latest of the releases that added them.

1. **An outbound proxy.** The `proxy` client option was added in 1.71.0 (2026-09-15).
2. **Compaction.** The compaction parameter and signed compaction blocks arrived in 1.71.0 as beta features.
3. **Compaction from the tool runner.** The SDK's tool runner gained `compact_before_next_turn()` in 1.73.0 (2026-09-22).
4. **The model `claude-sonnet-5-5`.** It was added in 1.74.0 (2026-09-28).
5. **Cache diagnostics outside beta.** Version 1.74.0 made them generally available through `diagnostics` on `Message` and `MessageCreateParams`.

Requirements 4 and 5 set the floor at 1.74.0.

**Changing the model.** Suppose the team drops requirement 5. With `claude-opus-5-5`, which was added in 1.73.0, the floor falls to 1.73.0. Choosing `claude-fable-5-1` or `claude-mythos-5-1`, both supported from 1.68.0 (2026-09-01), does not lower it further, because the tool runner method still needs 1.73.0.

**What else those releases included.** Version 1.71.0 added `url_sources` to the web fetch tool, a `workspace_id` parameter to user profiles methods and, in beta, `thinking_mismatch_allowed` entries in `input_transformations`. Version 1.73.0 brought beta support for inline tool definitions and MCP tool-list pinning. Version 1.74.0 introduced the `between_tools` thinking type and typed event type values for the Managed Agents events list filter.